**An earlier `allow` on a send tool**

An `allow` that an administrator set earlier in `toolPolicy` for a local Microsoft 365 connector send tool, such as `outlook_forward_mail`, takes effect when a device updates to Claude Desktop 18.57950.1 or later. If it names the tool exactly and comes from an accepted configuration source, Claude then calls the tool in the Claude tab without asking. To keep the approval on each call, set the tool to `ask` before devices update.

```json
{
  "toolPolicy": {
    "outlook_forward_mail": "ask"
  }
}
```